# Questions and answers: who does what when an MCP prompt runs

**Which side holds the prompt logic?**
In the Model Context Protocol (MCP), the server defines the prompt logic, while the client and Claude handle execution. This clean separation makes sophisticated, multi-step workflows easy to create, and users trigger them with simple commands.

**Does the client fill in the argument values?**
The client supplies the values, but the MCP server performs the substitution. It generates the complete prompt with each value placed in the appropriate spot.

**What does the client get back?**
In a Python MCP client, the `get_prompt` method returns `result.messages` from the session's response. These messages form a conversation that is ready to be fed directly into Claude.

**What happens after a user picks a prompt?**
In the command-line interface of the example client from the Claude Academy course on Claude with Google Cloud's Vertex AI, four things follow in order. The prompt is retrieved with the user's arguments interpolated. The complete prompt goes to Claude. Claude executes whatever tool calls are needed to fulfill the request. The formatted result is then returned.

**Who is responsible for a prompt being good?**
The author of the MCP server writes the definition, so the standards apply there. A prompt should be high-quality, well-tested, and relevant to what that server is for.